A university IT team had one line in its Claude Desktop settings that shut off everything still in testing. Its administrator, Ingrid, now wanted finer control: let lecturers have conversations with Claude, but keep code-based analysis of attachments off.

The line was `betaFeaturesEnabled`, a managed configuration key that Claude Desktop v1.13576.0 (2026-06-16) added for third-party (3P) deployments. Set to false, it disabled every beta feature in the deployment, including the Chat tab. Two days later, v1.14271.0 (2026-06-18) deprecated it in favor of per-feature keys.

Ingrid should use those instead. `chatTabEnabled` controls the Chat tab. `chatAdvancedFileAnalysisEnabled`, off by default, lets Claude analyze attached files by running code in a sandbox scoped to the session's attachments. The v1.14271.0 release also made the Beta label in the Setup window informational only.